The subject check for Claude Tag identity tokens in Federated agent access has a strongest form and a minimum form. The strongest accepts only the exact subjects of your own agents. The minimum requires the subject to start with your **Subject prefix**, including the `/agent/`:

```
wimse://identity.anthropic.com/org/<your organization ID>/agent/
```

A gateway, an authorization server, or a Google Cloud attribute condition can pin the `iss` and `tenant` claims instead, because `tenant` carries the same organization ID.